**`ModelContextProtocol.AspNetCore` in an OAuth-protected C# MCP server**

`ModelContextProtocol.AspNetCore` is the Model Context Protocol (MCP) C# SDK package referenced by an ASP.NET Core MCP server. Pairing version 2.4.0 with `Microsoft.AspNetCore.Authentication.JwtBearer` 10.0.14 lets the server validate OAuth access tokens issued as JSON Web Tokens (JWTs). The project is based on `Microsoft.NET.Sdk.Web`, targets .NET 10, and starts with `dotnet run`.

```xml
<Project Sdk="Microsoft.NET.Sdk.Web">

  <PropertyGroup>
    <TargetFramework>net10.0</TargetFramework>
    <Nullable>enable</Nullable>
    <ImplicitUsings>enable</ImplicitUsings>
  </PropertyGroup>

  <ItemGroup>
    <PackageReference Include="Microsoft.AspNetCore.Authentication.JwtBearer" Version="10.0.14" />
    <PackageReference Include="ModelContextProtocol.AspNetCore" Version="2.4.0" />
  </ItemGroup>

</Project>
```